**What costs trust when AI helped with the work**

Trust suffers when AI use is disclosed vaguely or not at all, and it suffers most when a reader finds out afterward that AI was involved. A detailed account usually has the opposite effect. Describing exactly how something was made, including what a tool such as Claude did, demonstrates care about the process, verification of the output, and confidence in the result. For that reason, attaching a specific AI diligence statement, which discloses AI's role and your accountability, raises credibility in most cases.